A request to the Claude Messages API that wants both prompt caching and an on-demand browser or computer toolset has to place its breakpoint on some tool that is not deferred. The reason is that a deferred definition falls outside the cached prefix. In terms of fields: once the toolset's members have `defer_loading` turned on in `configs`, the toolset entry should not carry `cache_control`, and that property moves to a non-deferred tool in the same `tools` array.